**Q: Claude's response says `schema_enforcement_failed`, but it contains tool calls that look mostly okay. Can I just run them?**

No. Discard the response, and don't run any of its tool calls, even if they look usable. In the Claude Messages API, `stop_reason` explains why generation stopped, and the value `schema_enforcement_failed` appears in the rare cases where the output doesn't match your schema.

Check the stop reason before executing tools. The signal for running a tool and returning its result is `tool_use`. In Python, where `response` comes from `client.messages.create`, a guard can sit ahead of your tool-running code:

```python
if response.stop_reason == "schema_enforcement_failed":
    response = None  # Discard it and skip its tool calls
```